`anthropic.ThinkingBlock` and `anthropic.TextBlock` are the two content types to handle when reading a Claude API response with thinking (Claude's internal reasoning) in the Anthropic Go SDK. The first exposes the reasoning as `Thinking`, and the second exposes the reply as `Text`. One or more thinking blocks precede the text block in `resp.Content`, and a type switch on `block.AsAny()` tells them apart.

```go
for _, block := range resp.Content {
    switch b := block.AsAny().(type) {
    case anthropic.ThinkingBlock:
        fmt.Println("reasoning:", b.Thinking)
    case anthropic.TextBlock:
        fmt.Println("answer:", b.Text)
    }
}
```